A finance operations lead wants to split Claude token consumption by team, key and workspace. She asks a developer which labels a row of figures can carry.

The answer is the `group` object in each row from Get Token Usage By Dimension, the Claude API's beta endpoint `GET /v1/organizations/analytics/usage`. Its dimension fields are `actor`, `actor_type`, `agent_id`, `api_key_id`, `claude_project_id`, `claude_tag_category`, `claude_tag_user_id`, `context_window`, `deployment_id`, `environment_id`, `inference_geo`, `model`, `organization_id`, `product`, `rbac_group_id`, `service_tier`, `session_id`, `slack_channel_id`, `speed`, `tags`, `user_profile_id` and `workspace_id`.

The developer picks the breakdown with `group_by[]`, for example `group_by[]=api_key_id`, and gets one row per combination that has usage. Fields such as `workspace_id` and `rbac_group_id` are populated only when requested in `group_by[]`. Team rows overlap: a user in several RBAC groups counts fully in each, so the true organization total comes from the same query without `group_by[]`.